An investigation tool marks any passage beginning with "[Text from file" as something Claude sent to a connector. Its developer wonders whether the label is proof. In Compliance API remote session transcripts for Claude Enterprise organizations, some organizations' connector text passes through a file and appears as extra `text` entries ending the tool result. A tool can return text that looks like such an entry, so the label alone confirms nothing.

Sent text can be verified. The `tool_use` block's `input` holds `sha256:<hash>:<path>`. Take an untruncated entry, drop its first line, `[Text from file sha256:<hash>:<path>]`, compute the SHA-256 hash of the remaining UTF-8 text, and compare it with the hash in `input`. Entries are cut at 10,000 bytes by default, and `tool_result_max_bytes=-1` returns more. Saved connector results, headed `[Text from file <path>]`, have no hash to check.